The breaking changes in Claude API version `2026-10-21` are one of two sources of code work when an integration leaves version `2023-06-01`. Each breaking change that affects the integration needs a fix. The second source is the new SDK or CLI version, which needs code changes of its own. Both sets of edits are released together with the version switch, and the integration is tested against `2026-10-21` before that release. On Amazon Bedrock, calls to models numbered 4.6 or lower are an exception and keep the API version they use today.